Attaching vaults to a Claude Managed Agents session through an update request does not work yet. The beta Update Session endpoint (`POST /v1/sessions/{session_id}`) holds a place for the feature, an array of IDs beginning with `vlt_`, but it is reserved for future use and setting it causes the request to be rejected. Leave that field, `vault_ids`, out of update bodies.